**I'd rather not rely on auto-detection in my scripts. Is there a way to tell `ant` exactly how to encode a file I reference with `@`?**

There is. In the `ant` CLI for the Claude API, an `@` file reference such as `"@./scan.pdf"` inlines a file's contents into a request field. By default the CLI detects the file type and base64-encodes binary files on its own. Two prefixes force a specific encoding:

- `@file://` sends the contents as plain text.
- `@data://` sends the contents as base64.

So a field that expects base64, like the `data` of a `type: base64` document source, can use `@data://`, while a text field such as an agent's `system` prompt can use `@file://`. File references work in stdin documents and in structured flag values like `--message`.